**Q: DAU is just everyone who logged in that day, isn't it?**

Not necessarily. According to the metrics-review skill in Anthropic's product-management plugin, DAU, WAU and MAU (daily, weekly and monthly active users) count unique users who perform a qualifying action in a day, week or month. A login is one possible qualifying action, but a page view or a core action could also be the bar. The skill treats "What counts as 'active'?" as a key decision and says to define it carefully, because different definitions tell different stories about the same product.